`initial_context` is where the Clinical Trial Initialization Skill, in Anthropic's anthropics/healthcare repository, has Claude capture substantial documentation that a user includes in the initial prompt. The material is preserved in the waypoint file, the JSON metadata record used by later protocol development steps. Listed examples are detailed technical specifications or an investigator's brochure, preclinical or Phase 1/2 results, competitive analysis or market research, technical architecture descriptions or chemistry data, engineering design documents or manufacturing process, and clinical rationale or preliminary efficacy/safety evidence.